To let a Claude Managed Agents coordinator read open diligence issues using an end user's Linear token, one Anthropic workshop keeps that token in a Vault and connects over MCP. The participant puts `LINEAR_API_KEY` and `LINEAR_TEAM_ID` into `.env` and creates fictional issues with `./bin/seed-linear.sh`. Next comes a Vault containing the same token, with `VAULT_ID` set, and finally the "MCP" toggle switched on in the New Session modal. This is the optional MCP + Vault via Linear part of Deal Desk.